`text_editor_20250728` and `bash_20250124` are the tool types for the text editor tool and the bash tool, which Claude typically uses alongside computer use. A Messages API request can list both next to `computer_toolset_20260801`. Each of the two companion tools has a `name` field, while the computer toolset entry has only a `type`. This Python SDK request declares all three for `claude-opus-5-6`:

```python
client = anthropic.Anthropic()

response = client.messages.create(
    model="claude-opus-5-6",
    max_tokens=1024,
    tools=[
        {"type": "computer_toolset_20260801"},
        {"type": "text_editor_20250728", "name": "str_replace_based_edit_tool"},
        {"type": "bash_20250124", "name": "bash"},
    ],
    messages=[{"role": "user", "content": "Save a picture of a cat to my desktop."}],
)
print(response)
```